**What happens to `probable_standard` rows**

`probable_standard` is the flag that the `data-consolidate` skill in Claude for Manufacturing puts on actuals rows whose hours look like an ERP posting the routing standard. Flagged rows remain in the dataset and are shown. The figures that set the flag are printed, and the report names the flag by its value so the estimator can find it on the tab. The `quote-build` skill will not rank these rows above a geometry-derived estimate.